**Q: A coworker told me agents on monday.com get their own names and avatars, like staff members. Is that right, and why bother?**

Your coworker is right. Each monday.com agent is given a name and an avatar, along with access permissions and restrictions. Colleagues assign agents work through triggers and mentions in the monday platform. An August 2026 claude.com article says the design was intentional and answered a pattern monday noticed across its customer base: many enterprises want to put AI to work, but they often stall at an AI chat that runs parallel to where they actually do the work. monday embeds agents directly into workflows so that people can interact with them as they would with colleagues.